`to_dict()` and `model_dump(exclude_none=True)` are the safe ways to serialize an on-demand `compaction` block by hand in the Anthropic Python SDK, for code that calls `client.messages`. The block is the signed summary from the Claude API beta `compact-2026-09-04`. A plain `model_dump()` adds `citations: null` and `text: null`, and the API rejects the block in that form. The recommended route is `client.beta.messages`.

```python
content = [block.to_dict() for block in summary.content]
# or
content = [block.model_dump(exclude_none=True) for block in summary.content]
```